Pause and archive both stop a scheduled deployment, the Claude Managed Agents (beta) resource that starts agent sessions on a cron schedule, but only pause can be undone. A paused deployment can be unpaused later and return to its schedule. Archiving is terminal: the schedule ends, and the deployment can no longer be modified. The Python SDK calls are:

```python
client.beta.deployments.pause(deployment.id)    # reversible
client.beta.deployments.archive(deployment.id)  # terminal
```